**How to give Managed Agents sandboxes Git or Python on Kubernetes**

This procedure is for self-hosted Claude Managed Agents (beta) sandboxes run by the `cma-sandboxes` Helm chart, which starts one pod per session. The sandbox image that Anthropic publishes is Alpine Linux carrying `bash`, `curl`, `jq`, and the `ant` CLI. An agent can't add packages in the middle of a session, because the chart makes the root filesystem read-only and runs the image as a non-root user. Extra tools have to be in the image before the session starts.

1. Build both images from the `anthropics/anthropic-cli` repository at the release's tag, with Git, Python, or the other tools added to the sandbox image. The Install section of the chart's install guide on GitHub has the commands.
2. Push the images to your own registry under the names `cma-dispatcher` and `cma-sandbox`. Tag each with the chart's version.
3. Set the chart's `image.registry` value to that registry.
4. If your values pin image digests, replace them with the digests of the images you built.
5. Check that the new tools can reach the hosts they need.

The last step matters most when `egress.mode` is `fqdnGke`. That mode is available on GKE with Dataplane V2, and it permits connections only to port 443 on the hosts in `egress.fqdnGke.hosts`. Add every host that the agents' commands contact, such as the server that Git fetches from. Leave `api.anthropic.com` on the list, unless your sandboxes reach the API through a proxy.

On other clusters, and on GKE without Dataplane V2, there is no host list to maintain, since the default egress mode is the only one offered.